**Fetching bootstrap configuration with no sign-in**

Claude Desktop can retrieve its configuration from a bootstrap server, an HTTPS endpoint the organization hosts, without asking the user to sign in first. Two conditions produce this: `bootstrapOidc`, the key for a separate identity provider, is absent, and request headers are configured, which the app then accepts as enough authentication. A configured `Authorization` header is not always what gets sent, since the bearer token of a signed-in user overrides it. The headers themselves come from `bootstrapHeaders`, `bootstrapHeadersHelper`, or both.